**Q: A colleague told me there are free credits for trying Claude Ship on our pull requests. Does every customer get them, and how much is it?**

Not every customer. Promotional Claude Ship credits are for eligible Enterprise organizations, which can claim them. Claude Ship itself, the set of GitHub pull request agents made up of Code Review, PR Steward, and Claude Approvals, is offered on both Team and Enterprise plans, but the promotion names only Enterprise, and being on Enterprise doesn't by itself mean you qualify.

Who qualifies, the amount, and the dates are set out in the credit terms at https://support.claude.com/en/articles/17603594-free-code-review-promotional-credits-for-claude-enterprise. Normally, each agent is billed on token usage through your organization's usage credits, separately from your plan's included usage.